**Q: We run our MCP server as a hosted service at a URL. There's no package to install at all. Do we really have to invent an npm package just to be listed in the MCP Registry?**

You don't. When a Model Context Protocol server is available only at a public remote endpoint, the MCP Registry (currently in preview) accepts its metadata with no package behind it.

That lets you skip the Node.js and npm account prerequisites, the step of adding `mcpName` to `package.json` for verification, and the npm publish. Start directly at installing the `mcp-publisher` CLI, and describe the endpoint in a `remotes` entry in `server.json`, the metadata file you publish. One condition applies: the remote URL must be publicly accessible.